Anyone who wants Claude connected to Swagger, Zephyr, Reflect, QTM4J or QMetry can find all five named in a single Claude marketplace listing. That same listing also names PactFlow, Collaborator, BugSnag and BearQ, which brings the count of named tools to nine. All of them are SmartBear tools, and the listing that covers them is the SmartBear plugin.